Two colleagues at a design agency want to try letting Claude call a tool inside their network. One already runs a server for it; the other has nothing to expose yet and wonders whether he must build something first.

He does not need to. The `/create-docker-mcp-tunnel` command in the mcp-tunnels plugin has Claude ask the user, through AskUserQuestion, which upstream MCP server the tunnel should lead to. There are two answers.

With "I have an MCP server already", Claude gets the server's reachable address as `scheme://host:port` and picks a route subdomain with the user, for example `wiki`. The subdomain is the name placed in front of the tunnel domain.

With "Use the sample server", Claude scaffolds the FastMCP `hello-server` as a Docker Compose service called `hello-mcp` and gives it the route subdomain `echo`.